**How Claude reads, changes or deletes data in a connected app**

Mid-conversation, Claude may read from a connected application, create, modify or delete its data, or act for the user. Its reach stops at the resources the user permitted the server to access, but it's still up to the user to follow what Claude does and check for destructive or unintended effects. These abilities come from tools supplied by a remote MCP (Model Context Protocol) server, added as a custom connector, and the developer of that server decides what each tool does.